**Why some entries behave differently on Windows**

Windows names cannot contain `*` or `?`, so a literal-marked path holding either character cannot name anything and is skipped. Checking whether a UNC path exists would require asking the share, so a UNC pattern keeps only its pattern reading instead of also counting as a literal path. Both exceptions apply to the filesystem configuration of Anthropic Sandbox Runtime (srt) when it runs on Windows.